Kwame, a game developer, points his agent at a subfolder of his studio's repository. The written instructions from the top folder reach the agent, and so do the shared skills, but the hooks defined up there never load. He suspects a bug.

The behavior matches how the `"project"` setting source of the Claude Agent SDK searches. It is enabled by including `"project"` in `settingSources` (`setting_sources` in Python) or by omitting the option. With `<cwd>` as the working directory, it looks in different places for each kind of file:

- Project `settings.json` and hooks come from `<cwd>/.claude/`.
- CLAUDE.md and `.claude/rules/*.md` come from `<cwd>` and its parent directories.
- Skills, commands, and subagents come from `<cwd>` and every parent directory up to the repository root.

To load the top-level hooks, Kwame sets the `cwd` option to the top folder.